**Claude A and Claude B in Agent Skill development**

"Claude A" and "Claude B" are labels for two roles in the most effective process for developing an Agent Skill (a `SKILL.md` instruction package). Claude A is the instance that works with the developer to design and refine the instructions. Claude B is a fresh instance with the Skill loaded, which tests those instructions on real tasks. The split works because Claude models can write effective agent instructions and can also identify what information agents need.